Checking an ad platform's claims takes outside data: how many leads and closed deals are attributed to each source, and how much revenue was actually collected in the period. In Anthropic's Small Business plugin, the ad-manager skill assigns collected revenue to QuickBooks, Shopify or Square, all of them optional. For the lead and deal counts it names HubSpot, also optional but rated high value because it serves as the truth check on platform figures.